**Q: Zoom plugin skill folder names: is there a standard set?**

There is. The naming conventions in the contribution guide for the Zoom plugin in anthropics/knowledge-work-plugins say to keep canonical skill folder names aligned with `skills/start/SKILL.md`. The guide says that the current canonical folders include these:

- `general`, `rest-api`, `webhooks`, `websockets`, `meeting-sdk`, `video-sdk`, `zoom-apps-sdk`
- `rtms`, `team-chat`, `ui-toolkit`, `cobrowse-sdk`, `oauth`, `zoom-mcp`
- `contact-center`, `virtual-agent`, `phone`, `rivet-sdk`, `probe-sdk`

That makes 18 listed names. The guide introduces them with the word "include", and `skills/start/SKILL.md` is the file to compare a folder name against.